**Worked example: folding minor stages into one subsection**

Suppose that a part of a Clinical Trial Forecast report, produced by the skill in anthropics/life-sciences, has four subsections that each describe a stage, and each stage moves the estimate by about 1 percentage point. The prompt `condense_part.md` directs Claude as follows.

**Apply the threshold.** All four stages fall below the cutoff of roughly 2 percentage points, so they are merged into a single short subsection called "Stages that are not drivers". That subsection may hold 3 to 5 bullets in total. Each stage receives one sentence that reports its value and its swing.

**Choose the words.** If one stage concerns non-responder imputation and another concerns attenuation, both terms appear unexplained, because the audience has a pharma development or biostatistics modelling background. The same holds for estimand, co-primary, alpha allocation, winner's curse, tetrachoric correlation, mixture prior, conditional power, Monte Carlo interval and responder difference in percentage points.

**Remove private labels.** If a stage was referred to by a symbol such as θ, K, W or R, by a parameter id or by a label that the simulation model assigned to a component, the sentence says what the thing is instead. A scenario is described by what it assumes.

**Return the result.** The part keeps its original heading and heading levels as well as its bracket citations. A figure line that survives is copied without any change from its existing form:

```
![…](figures/…)
```

Only `section_markdown` is returned.